**Choosing a run frequency: what each interval costs**

How often should a scheduled deployment fire? On self-hosted Claude Managed Agents, where the server begins a new session for every scheduled run, the interval affects disk use, error recovery and worker availability.

**Disk.** Finished runs' sessions stay unarchived. On Kubernetes each one holds a 10 GiB volume unless you change `sandbox.workspace.size`, and the space returns only when you free the volumes.

| Interval | Runs per day | Added per day at 10 GiB |
| --- | --- | --- |
| Daily | 1 | 10 GiB |
| Hourly | 24 | 240 GiB |
| Every 15 minutes | 96 | 960 GiB |

**Retries.** A run that hits a temporary error, a rate limit for example, is tried again every 2 minutes for as long as an hour. Schedules that fire more often than hourly are excluded, so the 15-minute row gets no retries at all.

**Contention.** People's messages take priority when all servers are busy. A scheduled run is held for up to 30 minutes and then starts. If its schedule comes due several times during the hold, those occurrences collapse into a single run, so a short interval doesn't guarantee a matching number of sessions. Frequent delays call for another server or a higher `scheduler.max_concurrent_turns`.

**Stalled workers.** A run may stop to wait for a person, and one wait for approval can occupy a worker for an hour. Equip the agent with tools that need no approval, and state in the run's first message that no one is available to answer questions.